**What does the smallest Claude request look like in Ruby?**

*First time with the Anthropic Ruby SDK. I have the gem installed and just want to send one question to Claude Opus 5.6 to see it work.*

Call `client.messages.create` with a model, an output token limit and a list of messages:

```ruby
require "anthropic"

client = Anthropic::Client.new

message = client.messages.create(
  model: :"claude-opus-5-6",
  max_tokens: 16000,
  messages: [
    { role: "user", content: "What is the capital of France?" }
  ]
)
```

The model is given as a Symbol, written with quotes (`:"claude-opus-5-6"`) because the name contains hyphens. Each message is a plain hash with `role` and `content` keys. The reply comes back in `message.content`, which is an array of blocks.